**Receiving broadcast streaming responses in a Windows Zoom Video SDK app**

Responses to broadcast streaming operations in the Zoom Video SDK for Windows are delivered to the app's `IZoomVideoSDKDelegate` implementation. The response to starting a broadcast, with a success flag and a channel ID, comes through `onStartBroadcastResponse`. For stopping a broadcast, a success flag alone comes through `onStopBroadcastResponse`. When the app gets the broadcast status, a success flag and a status value come through `onGetBroadcastControlStatus`.

```cpp
void onStartBroadcastResponse(bool bSuccess, const zchar_t* channelID) override {}
void onStopBroadcastResponse(bool bSuccess) override {}
void onGetBroadcastControlStatus(bool bSuccess,
                                 ZoomVideoSDKBroadcastControlStatus status) override {}
```